**I was planning to set a 30-minute expiry on Claude's prompt cache by passing seconds from Java. Which method takes the number?**

There is no number to pass. In the Claude Java SDK, cache control for prompt caching is carried by `CacheControlEphemeral` from `com.anthropic.models.messages`. Its builder has a `.ttl(...)` setting (time to live) that takes a named value: `CacheControlEphemeral.Ttl.TTL_5M` for five minutes or `CacheControlEphemeral.Ttl.TTL_1H` for one hour.

```java
import com.anthropic.models.messages.CacheControlEphemeral;

CacheControlEphemeral cache = CacheControlEphemeral.builder()
    .ttl(CacheControlEphemeral.Ttl.TTL_1H)   // or TTL_5M
    .build();
```

To cover a 30-minute window, choose `TTL_1H`. The `.ttl(...)` call is optional, so `CacheControlEphemeral.builder().build()` is also valid. Attach the object with `.cacheControl(cache)`, for example on the `TextBlockParam` that holds your system prompt.